Four observations serve as a fast test of a Zoom Video SDK app: a valid JSON Web Token (JWT) payload coming back from the signature endpoint, two users successfully joining one `topic`, success results from the calls that start audio and video, and browser logs free of mixed-content or cross-origin (CORS) blocking. The Video SDK 5-Minute Preflight Runbook groups them as its quick probes. That runbook belongs to the partner-built Zoom plugin in Anthropic's `knowledge-work-plugins` repository.